Every time Lena runs her Claude Code plugin's slash command to search a large website codebase, she has to stop and approve each tool use. She would like fewer of those interruptions for this one command.

The frontmatter field `allowed-tools` addresses this. The example-plugin in anthropics/claude-plugins-official describes it as the list of pre-approved tools for that command, and notes that it reduces permission prompts. Its legacy example command, `commands/example-command.md`, lists four tools:

```yaml
---
allowed-tools: [Read, Glob, Grep, Bash]
---
```

Lena adds a line like this to the YAML block at the top of her command file, naming the tools her command uses. The README's user-invoked skill example shows a shorter list, `[Read, Glob, Grep]`, so the list can differ from one command to another.